**`billing:attribution` access tokens: billing and accepted endpoints**

A `billing:attribution` access token, issued through Claude Platform OAuth (beta), separates identity from payment. It authenticates as the operator service account of the app that holds it. On `/v1/messages` and `/v1/chat/completions`, however, the request is billed to the customer whose connection issued the token. It isn't a general-purpose credential for the Claude API: it works on a specific list of endpoints, and any endpoint outside that list refuses it.